The termination clause of the SIL Open Font License 1.1 is one sentence long: "This license becomes null and void if any of the above conditions are not met." The conditions it refers to are the five attached to the license's grant of permission, such as the ban on selling the font files by themselves. Anthropic's anthropics/skills repository reproduces the license, clause included, in THIRD_PARTY_NOTICES.md.